# Code review: a Windows policy script for Claude Desktop

The author, an administrator on a Team or Enterprise plan, wants computer use off and extensions governed by the in-app allowlist.

```powershell
Set-ItemProperty -Path "HKCU:\SOFTWARE\Policies\Claude" -Name "computerUseEnabled" -Value 0 -Type DWord
Set-ItemProperty -Path "HKLM:\SOFTWARE\Policies\Claude" -Name "isDesktopExtensionEnabled" -Value 0 -Type DWord
```

**Missing key creation.** Start with `New-Item` and `-Force` so that the machine-wide path exists. The DWord type is right for Boolean and integer policies.

**Wrong hive.** `computerUseEnabled` belongs under `HKEY_LOCAL_MACHINE\SOFTWARE\Policies\Claude` as a DWORD of 0. False turns computer use off on that computer for every account; true never turns it on. The key is not set by default and requires version 5.1231.0 or later.

**Allowlist conflict.** Policies at the user-machine level override the in-app allowlist. Neither `isDesktopExtensionEnabled` (extensions) nor `isDesktopExtensionDirectoryEnabled` (extension directory access) may be false, or the allowlist can't populate the available registry. Both default to true, as does `isLocalDevMcpEnabled` for local MCP servers. On Enterprise, all three are also in Organization settings (beta).

```powershell
New-Item -Path "HKLM:\SOFTWARE\Policies\Claude" -Force
Set-ItemProperty -Path "HKLM:\SOFTWARE\Policies\Claude" -Name "computerUseEnabled" -Value 0 -Type DWord
Set-ItemProperty -Path "HKLM:\SOFTWARE\Policies\Claude" -Name "isDesktopExtensionEnabled" -Value 1 -Type DWord
Set-ItemProperty -Path "HKLM:\SOFTWARE\Policies\Claude" -Name "isDesktopExtensionDirectoryEnabled" -Value 1 -Type DWord
```

**For later additions.** The two strings for running an EDR sensor in Cowork use the same HKLM path. `coworkEDRIntegration` (beta) is the full path of the vendor's signed sensor package on the user's computer, and no package is installed while it is unset. `coworkEDRIntegrationVendor` is the vendor's ID in lowercase. Neither is set by default.